**Input tokens when old messages stay in the request**

Q: We track spend closely. Suppose 200 messages precede the `compaction` block and I must resend them all because one async tool call is still running. Do all 200 count as input?

A: No, as long as the block has a summary. With threshold compaction (beta) on the Claude API, just two items among those retained messages count toward input tokens: the running call and its latest result. Claude still receives both of them.

The messages stay in the request so the API can pair later `tool_result` blocks with the call. Note the condition, though: the reduced count is tied to the block having a summary, and a block whose `content` is `null` has none.